**When plugin evals are switched off on Anthropic's side**

Anthropic can disable Claude Code's plugin eval command from the server, and no local change re-enables it. In that state `claude plugin eval` and `claude plugin eval init` both exit with code 1 before starting. On an up-to-date build, the remedy is to wait, run another `claude update`, and retry. The server-side shutoff is reported as:

```text
`plugin eval` is currently unavailable
```